**Q: I've built a fair number of Claude Cowork automations. How does Miro's Kate Hostetler suggest structuring them as they grow?**

Hostetler, Senior Product Marketing Manager at Miro, told Anthropic that the best version starts by zooming out. Each piece should be kept clean and simple, and the pieces should then be chained together. She described the chaining as "automating the thing that triggers the automation that triggers your deliverables." She offered this after describing two extremes she sees teams get wrong: overbuilding skills and automations without maintaining them, and never customizing Claude to the team beyond using it as a personal chatbot.